**Listing vault credentials on the Claude API only gives me 20. Can I get 500 in one call?**

No, a single page tops out at 100. The beta List Credentials endpoint (`GET /v1/vaults/{vault_id}/credentials`) takes an optional `limit` query parameter that sets the maximum number of credentials returned per page. When you leave it out, it defaults to 20, which explains the number you saw. To request the largest page allowed:

```bash
curl "https://api.anthropic.com/v1/vaults/$VAULT_ID/credentials?limit=100" \
    -H 'anthropic-version: 2026-10-21' \
    -H 'anthropic-beta: managed-agents-2026-04-01' \
    -H "Authorization: Bearer $ANTHROPIC_API_KEY"
```

For a vault holding more than 100 credentials, fetch further pages by passing each response's `next_page` value as the `page` query parameter.